In a setup where Claude Code reaches Google Cloud's Agent Platform through an LLM gateway, the token stored in `ANTHROPIC_AUTH_TOKEN` or `ANTHROPIC_CUSTOM_HEADERS` is the thing to refresh after a 401. Update that gateway token and send the request again. This advice is for gateway routing with `CLAUDE_CODE_SKIP_VERTEX_AUTH` set, and the message that prompts it begins `Google Cloud credentials expired or invalid`. It does not apply if the app that launched Claude Code owns the credential, which the hint indicates by saying the environment manages it.